To stop reading a Claude Managed Agents session's events at the right moment, a client needs two exit conditions: the session has terminated, or it has gone idle for a reason other than waiting on the client. Idle events that carry `requires_action` keep the loop going. The TypeScript below assumes that `stream` was opened with `client.beta.sessions.events.stream(session.id)` and that `handle` is your own function:

```ts
for await (const event of stream) {
  handle(event)
  if (event.type === 'session.status_terminated') break
  if (
    event.type === 'session.status_idle' &&
    event.stop_reason.type !== 'requires_action'
  ) break
}
```

This pair of checks is called the idle-break gate.